From a shell, an admin of a Claude Enterprise organization can delete an organization-owned Plugin's installation setting with three variables: the Plugin's ID, the target (`organization` or an `rbac_group_` ID), and an Admin API key that has the `write:plugins` scope. The curl command uses the DELETE method and sets the `anthropic-version` header to `2026-10-21`.

```bash
curl https://api.anthropic.com/v1/organizations/plugins/$PLUGIN_ID/installation_settings/$TARGET \
    -X DELETE \
    -H 'anthropic-version: 2026-10-21' \
    -H "Authorization: Bearer $ANTHROPIC_API_KEY"
```

This invokes the Plugins API's Remove Plugin Installation Setting endpoint.